**I'm writing a parser for Claude API user profiles. Which keys show up under `programs.efs.features`, and can I treat a missing one as off?**

Three Enterprise Frontier Safeguards features are defined on a beta user profile:

- `data_retention_exemption`: use of models that normally require data retention, without the data being retained.
- `cmek`: customer-managed encryption keys.
- `storage`: customer-owned storage.

Do not treat a missing key as off. Every feature that the caller's organization may read has a key whether or not it is approved, and a missing key does not mean the feature is inactive. Anthropic may add features, so ignore keys you do not recognize. Retrieve the profile to see these, since lists show `efs` as `null`; `user-profiles-2026-09-04` and earlier beta headers omit `programs`.